# Visual prompting with Claude

Because Claude accepts images as input, an instruction does not have to arrive as text in the message. It can be written on the image itself, a practice called visual prompting. Alex Albert's Claude Cookbook notebook "Best practices for using vision with Claude", published May 8, 2024, presents it as one of several techniques, alongside role assignment with step-by-step thinking and few-shot examples. The notebook uses the Anthropic Python SDK with the model name `claude-opus-5-5`, and three of its recorded runs show how the technique works.

The first run sent a user message that held an image block and nothing else. Such a message is allowed. The picture was a circle diagram that posed no question, so the reply had no task to perform and described the drawing: a black circle outline on a white background with a horizontal line inside.

For the second run, a question was added to the circle image, and the message again had no text block. This time the reply solved the problem, applying πr^2 to a radius of 12 to reach an area of 144π square units.

The third run combined marks on the image with a text question. Parts of a table were highlighted, and the text block asked, "What's the difference between these two numbers?" The wording names neither figure. The reply identified North America's net sales for the twelve months ended December 31, 2023 ($352,828) and December 31, 2022 ($315,880), and calculated a difference of $36,948.